# How to query a LlamaIndex ReAct agent over RAG tools with Claude

A ReAct agent alternates between reasoning about a task and calling tools. The Claude Cookbook's LlamaIndex ReAct agent tutorial (published March 2, 2024) builds one in Python with Claude Opus 5.5 as the LLM. Its tools are QueryEngine tools, which answer questions by retrieval over an indexed document (RAG). The steps below use Lyft's 2021 10-K filing and assume that `ANTHROPIC_API_KEY` is set.

**Step 1: Build the tool and the agent.**

```python
from llama_index.core import Settings, SimpleDirectoryReader, VectorStoreIndex
from llama_index.core.agent import ReActAgent
from llama_index.core.tools import QueryEngineTool, ToolMetadata
from llama_index.embeddings.huggingface import HuggingFaceEmbedding
from llama_index.llms.anthropic import Anthropic

llm = Anthropic(model="claude-opus-5-5")
Settings.llm = llm
Settings.embed_model = HuggingFaceEmbedding(model_name="BAAI/bge-base-en-v1.5")
Settings.chunk_size = 512

lyft_docs = SimpleDirectoryReader(input_files=["./data/10k/lyft_2021.pdf"]).load_data()
lyft_engine = VectorStoreIndex.from_documents(lyft_docs).as_query_engine(similarity_top_k=3)

lyft_tool = QueryEngineTool(
    query_engine=lyft_engine,
    metadata=ToolMetadata(
        name="lyft_10k",
        description=(
            "Provides information about Lyft financials for year 2021. "
            "Use a detailed plain text question as input to the tool."
        ),
    ),
)
agent = ReActAgent.from_tools([lyft_tool], llm=llm, verbose=True)
```

**Step 2: Ask in ordinary language.** The question goes to `agent.chat()` as a string:

```python
response = agent.chat("What was Lyft's revenue growth in 2021?")
```

**Step 3: Follow the printed trace.** With `verbose=True`, the agent prints its work on each query. You see a Thought, an Action that names the tool, the Action Input sent to that tool, and the Observation that came back. A last Thought and an Answer close the trace.

**Step 4: Read the answer.** The call returns an object, and the finished text sits in its `response` attribute. In a notebook, the tutorial renders it at a larger font size:

```python
from IPython.display import HTML, display

display(HTML(f'<p style="font-size:20px">{response.response}</p>'))
```